**Reading one control from the Security posture results endpoint, in Python**

The Compliance API's Security posture results endpoint reports how a Claude Enterprise organization currently rates on Anthropic's recommended security controls. For every control that it lists, the response supplies an `id`, a `display_name` and a `rating`. The function below turns one such control, already parsed from the response, into a dashboard row.

```python
LABELS = {
    "passed": "Passed",
    "failed": "Failed",
    "not_attested": "Not attested",
    "descriptive": "Descriptive",
}

def to_row(control):
    return (control["id"], control["display_name"], LABELS[control["rating"]])
```

The four keys in `LABELS` are the possible ratings. How a control reaches one depends on its kind and on whether an attestation, a person's recorded statement about the control, is in effect. With none in effect, an automatic control such as `sso_enabled` takes the outcome of its check, and a manual control such as `oauth_conditional_access` is `not_attested`. A `descriptive` control is not rated.

Keep three limits in mind when using the rows:

- **They describe one moment.** The rating holds for the time of the request, and no earlier values come with it. The Activity Feed is where changes over time are recorded.
- **They describe one organization.** Reporting across the organizations under a parent organization is what the endpoint is for, and it takes one call for each. The `id` of a control is the same in every organization, so it can join the rows.
- **They are not the whole page.** The response omits some controls and some attestations, so the Security posture page in claude.ai, the endpoint and the feed can disagree. A missing row does not prove that the page lacks the control.